An engineer maintains an aging server that runs test equipment. Claude Desktop now warns that Claude may stop connecting to the host, and a colleague's SSH session to it fails with `Incompatible SSH server`.

Both messages mean that the SSH server or the user's key needs a different encryption method. The full set of messages with this meaning is:

* A warning that Claude may stop connecting to a host
* `Incompatible SSH server`, or `Ask <host>’s admin to update its SSH server`
* `DSA keys not supported`, or `Add a newer SSH key on <host>`

To see which method to change, the engineer selects **Details** in the warning, and the colleague selects **View details** in the error. The text there points to the key exchange method, a DSA key, or a host key, cipher, or MAC mismatch. After making the matching change, they quit and reopen Claude Desktop.